**The Claude add-in for Excel needs a gateway token. What do I give people when the gateway is LiteLLM?**

Give them a LiteLLM virtual key. Create one for each user or team, and have users supply that key as the gateway token in the Claude for M365 add-ins. Virtual keys work only with a database connected to the proxy, so set that up first.

Two things are to be avoided. Don't store the key in an extension attribute, and don't assign these keys to a proxy admin user, because a key owned by a proxy admin can call LiteLLM's admin endpoints. The proxy's master key is also the wrong thing to distribute: it grants full admin access and belongs with administrators only. LiteLLM explains key creation at https://docs.litellm.ai/docs/proxy/virtual_keys.